`allowPackageManagers` in Java and PHP, `AllowPackageManagers` in C# and Go, and `allow_package_managers` elsewhere name one switch on a `limited` Claude Managed Agents (beta) environment. When it is `true`, sandbox code can reach the package manager hosts, which include every repository and path on `github.com`, `gitlab.com`, and `bitbucket.org`. Anyone can publish content on those sites, and sandbox code can upload files to them. Keep it `false` unless the environment's `packages` (`Packages` in C# and Go) setting lists packages, a case that requires `true`.